# Troubleshooting: Finding What You Need in a Claude Web Search Response

When Claude uses its built-in web search tool (type `web_search_20250305`), the response holds several types of blocks, and each type carries a different piece of information. The names below are the ones used with Python in the Claude Academy course "Claude with Google Cloud's Vertex AI": `TextBlock`, `ServerToolUseBlock`, `WebSearchToolResultBlock`, `WebSearchResultBlock` and `CitationsWebSearchResultLocation`. Match your problem to the block that answers it.

**The results look off topic, and you want to know what was searched.** Open the `ServerToolUseBlock`. It shows the exact search query Claude used, so you can compare that query with the user's question.

**You cannot tell what Claude is doing at a given step.** Read the `TextBlock`, which carries Claude's explanation of what it is doing.

**You need the results that came back.** Look in the `WebSearchToolResultBlock`, the block that contains the search results.

**You need a title or link for one page.** Use the `WebSearchResultBlock`. Each one is an individual search result with a title and a URL. The two result names are easy to confuse: the name that includes `Tool` refers to the container of results, and the shorter name refers to a single result.

**You want the support for one particular statement.** Check `CitationsWebSearchResultLocation`. It provides the specific text citations that back Claude's statements, which is more precise than a list of titles and URLs.